# Decision guide: stream the Claude response or wait for it in Java?

Expected duration is the main factor when choosing between a streaming and a non-streaming request in the Anthropic Java SDK. A non-streaming request returns the complete message at once, while a stream delivers data as it becomes available.

**The reply is short.** A non-streaming call to `client.messages().create(...)` is enough. Its default timeout is 10 minutes.

**The reply is short and the caller cannot wait long.** Stay with the non-streaming call and tighten the limit for that request alone by adding `RequestOptions`. In this snippet, `params` is a `MessageCreateParams` instance:

```java
import com.anthropic.core.RequestOptions;
import com.anthropic.models.messages.Message;
import java.time.Duration;

Message message = client
    .messages()
    .create(params, RequestOptions.builder()
        .timeout(Duration.ofSeconds(30))
        .build());
```

**The request runs long or `maxTokens` is large.** Use streaming. Some networks close connections that have been idle for a while, and a request caught that way can fail or time out before any response from Anthropic arrives. The SDK pings the API periodically to keep the connection alive, which lessens the impact of those networks. Even so, avoid pairing a large `maxTokens` value with a non-streaming call.

**The stream may go quiet for a long stretch.** A started stream fails when 5 minutes pass with no data. Raise that limit by supplying this value as the streaming request's `timeout`:

```java
Timeout.builder().read(Duration.ofMinutes(15)).build()
```

To have no such limit at all, use `Duration.ZERO` in place of `Duration.ofMinutes(15)`.